With duplicates removed, a tech lead at a cloud hosting firm must decide which confirmed bugs go first. Anthropic's guide "Using LLMs to secure source code" rates each deduplicated finding's severity on six criteria:

- **Reachability:** can an attacker reach the code from a real entry point, or only from internal code and endpoints?
- **Attacker control:** does untrusted input reach the sink, the code that uses it, intact, or is it sanitized or constrained upstream?
- **Preconditions:** does the bug need a non-default setting, a specific feature flag or a narrow time window?
- **Authentication:** can an unauthenticated attacker trigger it, or does it require a logged-in user or an admin?
- **Read vs. write:** can the attacker only read data, or also modify it?
- **Blast radius:** is one user affected or all, one tenant or the platform, userland or the kernel?